**Briefing: the Bitmovin connector for Claude**

*What it is.* Bitmovin has a connector in the Claude marketplace, at claude.com/marketplace/plugins/bitmovin-connector, where the listing offers an "Add to Claude" link. The connector joins the Bitmovin platform to Claude. Its tagline reads: "Connect Bitmovin to access player, observability, encoding, ads and more in one place".

*What Bitmovin says it does.* The listing opens with the line "Your entire Bitmovin platform, now in Claude." It then names six activities that users can carry out from Claude:

1. Analyzing Observability data.
2. Getting insights on ad performance.
3. Streaming video with Player.
4. Managing Encoding jobs.
5. Running Stream Lab tests.
6. Managing support tickets.

Bitmovin closes that list with "and much more", so the six are not presented as exhaustive.

*What appears inside the conversation.* Two capabilities are tied to MCP Apps. According to Bitmovin, the connector uses them to visualize QoE (quality of experience) metrics and ad metrics through interactive charts, and to stream DASH or HLS playback directly in the chat.

*How the tools are organized.* Each listed tool name begins with a prefix that marks its area, and five prefixes occur: `encoding_`, `general_docs_`, `observability_`, `player_` and `streamlab_`. Four of them match Bitmovin products named in the description (Encoding, Observability, Player and Stream Lab), while `general_docs_` marks the documentation tools.